A contractor studying how Claude Code's built-in plugins are checked opens the anthropics/claude-code repository and wants to know where the checks live, how to run them and how the files are named.

Each mod, a plugin whose behaviour lives in a hooks module, keeps its tests in its own `tests/` folder. They run with a command such as:

```
claude plugin test mods/diff
```

A test file is named for what it covers under `hooks/`: `register.test.ts` goes with `hooks/register.ts`, and `git.test.ts` goes with the folder `hooks/git/`. The file holds its imports, the tier the mod loads in, and one `describe` titled with that same name, so `register.test.ts` for `diff` has `tier('builtin')` and `describe('register', …)`. Whatever several tests share sits under `tests/fixtures/`, with one export per file.